**From a webhook event name to its data type (Claude API beta)**

Given a `data.type` value from a Claude API beta webhook, the name of its data type can be worked out by capitalizing the resource and event words and placing them between `BetaWebhook` and `EventData`. The value `"session.requires_action"` belongs to `BetaWebhookSessionRequiresActionEventData`, `"deployment_run.failed"` to `BetaWebhookDeploymentRunFailedEventData`, and `"agent.archived"` to `BetaWebhookAgentArchivedEventData`. Written generally, the pattern is `BetaWebhook<Resource><Event>EventData`.